# Questions and answers: `SessionCreateParams` in the Anthropic Rust SDK

`SessionCreateParams` describes a session to be started in Claude Managed Agents, a beta feature reached through `client.beta()` in Rust. Of the cloud platforms' clients, only `platforms::aws` and `platforms::google_cloud` offer these methods.

**Do the parameters define the agent?**
No. They point to an agent and an environment that were created earlier, using their IDs. Agents are persistent, so they are created once and referenced afterward:

```rust
let params = SessionCreateParams::builder()
    .agent(&agent_id)
    .environment_id(&environment_id)
    .build();
```

**Is `.build()` the last call?**
Not necessarily. It separates two groups of settings. `.agent(...)` and `.environment_id(...)` go on the builder, ahead of `.build()`. Further settings such as `.async_tools(...)` and `.budget(...)` are chained onto the finished `SessionCreateParams`, after it.

**How are async tools switched on?**
Pass `BetaManagedAgentsSessionAsyncToolsParams::enabled()` to `.async_tools(...)`:

```rust
let params = SessionCreateParams::builder()
    .agent(&agent_id)
    .environment_id(&environment_id)
    .build()
    .async_tools(BetaManagedAgentsSessionAsyncToolsParams::enabled());
```

**Which modules do the types come from?**
Two different ones are involved.

| Type | Module |
|---|---|
| `SessionCreateParams` | `anthropic::types::beta::sessions` |
| `BetaManagedAgentsBudget` | `anthropic::types::beta::sessions` |
| `BetaManagedAgentsSessionAsyncToolsParams` | `anthropic::types::beta::sessions` |
| `BetaCurrency` | `anthropic::types::beta` |
| `BetaMonetaryAmount` | `anthropic::types::beta` |

The two money types live one level up, directly in `anthropic::types::beta`. They express the amount of a budget as a string of cents (`"500"` is $5), and that budget has to be present when the session is created because it can't be added later.